"Not a generic chatbot, but a purpose-built coaching presence" is how the Blank Metal team describes the AI coach it built with Wondr Health. Within a 10-minute onboarding conversation, a participant shares their "My Why," is guided through setting goals and gets answers drawn from Wondr's curriculum by way of retrieval augmented generation (RAG). The exchange begins building trust that carries the person toward a human coach. This coach, which runs on Claude, is called Wonda.